**Why a member cannot add a plugin or marketplace in Claude Desktop**

A Claude for Government member running Claude Desktop 1.37937.0 or newer may find that earlier plugins and marketplaces still function while adding new ones is blocked. That is the default state since release 2026.09.10.1. An admin can lift the block for the tenant, an organization, or a group by going to Config > Integrations and enabling "Let members add their own plugins" and "Let members add plugin marketplaces".